# Decision guide: where a reg-feed-watcher result goes next

The reg-feed-watcher skill in the regulatory-legal plugin of Anthropic's claude-for-legal repository sorts regulatory items into materiality tiers: "always material", "review-worthy", FYI, or skip. What follows a feed check depends on what it found.

**Did nothing rank above FYI?** Claude is instructed to give a short report in this form, with the count filled in: "All quiet. [N] FYI items, nothing needing attention."

**Is an item "always material" and likely to affect one of your policies?** The skill hands off to policy-diff, the step that compares a new regulation with your policy library. This handoff is an offer to run the diff, and both conditions must hold.

**Did that diff find a gap?** The gap passes to gap-surfacer, where it is tracked.

**Is the item an NPRM (a proposed rule) classified above "skip"?** Its comment deadline is logged to the comment-tracker automatically, provided comment tracking is enabled.

**Do the tiers look wrong?** If important items land in FYI, or routine ones come up as material, reg-feed-watcher will not alter the materiality threshold. You change the filter yourself by editing this file:

```
~/.claude/plugins/config/claude-for-legal/regulatory-legal/CLAUDE.md
```

The two tier-based handoffs use different entry bars. Policy-diff is offered for top-tier items with a likely policy impact, whereas deadline logging reaches any NPRM that escaped "skip". The gap-surfacer handoff is triggered by the outcome of a diff.